Among the features that work with async tools in Claude Managed Agents (in beta, with the header `managed-agents-2026-04-01`) is web fetch, and it carries one caveat about where a URL came from. Web fetch has a rule that refers to URLs that appeared in the session. A URL found in a custom tool's result might not count as one of them. A developer whose custom tools return links therefore can't assume that each returned link qualifies under that rule.